`--permission-prompts none` changes how Claude Code settles a permission prompt in a `claude -p` run. Your permission rules and permission mode apply first. Any call that still needs approval after that is denied, unless a `PermissionRequest` hook allows it. Claude Code reaches this outcome without asking the permission host, meaning an Agent SDK app's `canUseTool` callback or an MCP tool passed with `--permission-prompt-tool`.